Release day goes badly for a language-learning app's daily news digest: every request to `claude-opus-5-6` now returns a 400 error before any article is found. The release merged two config files, one naming approved newspapers and one naming banned tabloids, and it also began filling in the learner's country from free text.

Both changes touch rules of Claude's web search tool in the Messages API. A tool definition that contains `allowed_domains` and `blocked_domains` together is rejected with a 400. So is one whose `user_location.country` holds an unsupported code; the field expects a two-letter ISO 3166-1 alpha-2 code. The repair is to keep a single list and send a proper code:

```json
{
  "type": "web_search_20250305",
  "name": "web_search",
  "allowed_domains": ["example.com", "trusteddomain.org"],
  "user_location": {"type": "approximate", "country": "US"}
}
```